When a customer cancels a sales-coaching subscription, the team's offboarding script loops over every token stored for that person and retires them one at a time. The product runs on Claude Managed Agents (beta, header `managed-agents-2026-04-01`), and each customer's tokens live in a vault, the collection of credentials tied to one end user. The team still wants to look back later and see which services a former customer had connected.

One request replaces the loop:

```
POST /v1/vaults/{id}/archive
```

Archiving a vault cascades to all the credentials it holds, so none has to be handled separately. The secrets are purged, while the records are retained for auditing, which gives the team its history without the tokens. For webhook subscribers, a `vault.archived` event fires, plus a `vault_credential.archived` event for each credential underneath.